**Working with block content on a Java message after the v3 upgrade**

Java code for the Claude API that creates, tests, or visits a message's list of blocks needs a rename when it moves to SDK v3, which uses API version `2026-10-21`. Look for `ofBlockParams`, `blockParams()`, `isBlockParams()`, `asBlockParams()`, and the visitor method `visitBlockParams`. In each, `ContentBlockParams` takes the place of `BlockParams`, or of `BetaContentBlockParams` in beta code, so `asBlockParams()` turns into `asContentBlockParams()`. The content class itself moved too: v2's `MessageParam.Content` is the top-level `MessageContentParam`.